**Q: What should I have on hand before opening Connect storage for an EFS bucket on Google Cloud?**

Bring both project identifiers, because the Claude Console dialog for Enterprise Frontier Safeguards (EFS, in beta) uses each at a different point.

First come the project's **number**, a new bucket name that's unlikely to be in use, and the region, which is `us-east5` unless you select another. Check all three: after **Continue**, changing them means deleting the storage destination (Anthropic's record of your bucket) and connecting again.

Next, select **Terraform**, enter the project's **ID**, and download `customer-bucket-setup-gcs.tf` to an empty folder. Run the two `terraform` commands there. The dialog shows them with your own values.